**Turning off web search and web fetch for a managed agent**

My coding agent only works on code I hand it, so it has no use for the web. Can I disable the web tools while keeping the rest of the Managed Agents toolset? I'm on the C# SDK.

**Answer:** Yes. There are two web tools, fetch and search, and each gets its own entry in the toolset's `Configs` list with `Enabled = false`:

```csharp
var toolset = new BetaManagedAgentsAgentToolset20260401Params
{
    Configs =
    [
        new BetaManagedAgentsWebFetchToolConfigParams { Enabled = false },
        new BetaManagedAgentsWebSearchToolConfigParams { Enabled = false },
    ],
};
```

Include both entries to have both tools off, then pass `Tools = [toolset]` to `client.Beta.Agents.Create`. For Managed Agents (beta), the guidance is to turn the web tools on only when the job needs the web, so leaving them off suits your agent.